**Giving a managed agent external tools and data**

An agent sometimes needs to reach a tool, a data source, or a service that lives outside its built-in toolset. Claude Managed Agents, which is in beta, meets this need through a standardized protocol named Model Context Protocol, abbreviated MCP. The developer attaches MCP servers to the agent, and the agent can then use what those servers provide. This capability is called the MCP connector.